Giving specific coworkers access to a private Claude project shares the project and its knowledge base with them, but not the sharer's chats, which remain private until deliberately shared. On a Team or Enterprise plan, people from the organization can be entered by name or email address, or added in bulk by copying a list of email addresses into the "Add people or groups" field. Each addition comes with a permission level. All of this starts from the "Share" button located to the right of the project name.